Diego writes Python services inside WSL2, the Linux environment on his Windows laptop. When he logged in to Claude Code, no browser opened, so he copied the login URL across to Chrome by hand. He wants to skip that step the next time he signs in.

On WSL2, Claude Code can open the Windows browser itself if the `BROWSER` environment variable holds that browser's path. Diego sets the variable in his shell and then starts Claude Code:

```bash
export BROWSER="/mnt/c/Program Files/Google/Chrome/Application/chrome.exe"
claude
```

The path shown here points to Google Chrome on the Windows side. Someone who prefers a different Windows browser sets `BROWSER` to that browser's path in the same way.